**What is Adspirer Retail Media Ads? I saw it among the Claude plugins and couldn't tell what it's for.**

Adspirer Retail Media Ads is a plugin listed on the Claude marketplace at claude.com. It acts as a retail media agent, meaning an AI agent that works on retail advertising campaigns. It covers two ad platforms: Amazon Ads (also called Amazon Advertising) and Walmart Connect. The plugin's listing describes it as "an AI performance marketer for retail advertising that works like a member of your team." In practice, its job is to plan, launch and optimize campaigns on those two platforms with the user's approval.